**Q: Would raising the screenshot resolution stop Claude's computer use tool from clicking the wrong control altogether?**

Probably not, since those are two separate problems. When Claude picks an entirely different element, the likely cause is an ambiguous instruction or similar-looking elements close by. Fix that in the prompt: describe the target by look and position, as in "the blue Submit button in the bottom-right", and split the interaction into smaller steps.

Resolution becomes the suspect when accuracy is consistently poor. That pattern suggests the screenshots are too low in resolution, and 1280x720 is the baseline to try. Work out which symptom you have first, because each one calls for its own fix.